Two models must opt in to a beta before they can think between tool calls in the Messages API: Claude Opus 4.5 and Claude Haiku 4.5, both using the deprecated extended thinking. They are the only ones on the required-header list for interleaved thinking, so a model such as Claude Opus 5.5 is not on it. The header to send is `interleaved-thinking-2025-05-14`.